How long should a client pause after the beta Claude Tag API throttles it? The response supplies the answer as a number of seconds, and once they have passed the request can be resent. Throttling appears as status `429`, whether the Claude Enterprise organization exceeded one of the API's rate limits or Slack restricted the channel lookup that a setup request performs. The wait time is found in the `retry-after` header.